**The `autoPort` field in `.claude/launch.json`**

`autoPort` is a boolean that controls what the Claude Desktop Code tab does when a preview server's preferred port is already in use. With `true`, Claude finds and uses a free port automatically, which suits most dev servers. With `false`, Claude fails with an error. Choose `false` when the server must use a specific port, such as for OAuth callbacks or CORS allowlists. These lines in a `.claude/launch.json` entry require port 8080 exactly:

```json
"port": 8080,
"autoPort": false
```